The before-applying checklist in the Policy Redraft Memo, the output of the policy-redraft skill in Anthropic's claude-for-legal regulatory-legal plugin, has five items. First, confirm that this is the current approved version of the policy being redrafted. Second, verify the rule status and effective date at the Federal Register docket or with outside counsel. Third, get the policy owner's review. Fourth, follow the policy-change approval process. Fifth, update the gap tracker when the change is applied and approved, and not before.